Leila has just taken over administration at a robotics company. She has two pieces of JSON ready: a status line meant for all Claude Code users and a pre-edit check meant only for the firmware team. She can't find where each one goes.

Both are entered in the Enterprise Admin Console. Settings for everyone are edited under **Organization settings > Products > Claude Code**, which is where her `statusLine` belongs. Settings for one group live in that group's policy: she goes to **Organization settings > People > Permission policies**, opens the firmware group's policy, and adds her `hooks` to the JSON in its **Claude Code** section. In each place she clicks **Save changes**.

Both settings run commands on the developer's computer without asking the developer first, and they require Claude Code 2.1.336 or later.